**How wide can my worker pool be for an environment cleanup job?**

*I'm archiving a pile of old Claude Managed Agents environments. I figured non-create calls get the 600 RPM allowance, so I set 20 workers.*

The 600 figure covers non-create operations on Agents, Sessions and Vaults only. Environments in Claude Managed Agents (beta) have their own, tighter limit: 60 requests per minute per organization, with a maximum of 5 concurrent. It applies to all operations on Environments, so archiving, listing and retrieving count the same as creating.

Cut the pool to 5 workers or fewer and pace it to about one request per second overall. Since the scope is the organization, leave room for anyone else calling `client.beta.environments.*` at the same time.